**When Claude asks me to write code under the Learning Output Style plugin, do I start from a blank file, or is there some setup first?**

There is setup first. The Learning Output Style plugin for Claude Code has Claude do two things when it requests a contribution from you. Claude prepares the file context, including function signatures, so the outline of what you are filling in is already in place. Claude also explains the trade-offs involved in the decision. You then write the requested 5-10 lines with the signatures in front of you and an explanation of what is at stake in the choice.